**`user.define_outcome` kickoff (TODO(workshop-6))**

`user.define_outcome` is the event that kicks off an analyst session in the research-desk workshop, a Claude Managed Agents exercise in Anthropic's cwc-workshops repository. Participants write it in Act 3, at TODO(workshop-6) in `src/lib/sessions.ts`. The event carries three things: the task description, the rubric text and `max_iterations`. In the workshop's words, this replaces "send a message and hope" with "declare what done looks like and let the grader hold the line."